A site reliability engineer installed a Claude Code plugin that should run a check after Claude uses a tool, and the check doesn't seem to work. The check is a hook, which a plugin ties to an event such as `PostToolUse`. Where the symptom appears tells him which problem he has.

If the hooks failed to load, the **Errors** tab of the `/plugin` panel shows a load failure such as `Couldn't load hooks from <path>`.

If the hooks loaded but went wrong when they ran, the transcript shows `<hook name> hook failed` notices, with stderr to read underneath. The transcript can also show a blocking error, because a hook that exits with code 2 blocks the action it ran for.

A hook can also load without error and never fire. In that case he opens the plugin's details in `/plugin`, then checks the case-sensitive event name and the hook's `matcher`.